A fallback attempt on a Claude API `/v1/messages` request can carry over the request's thinking configuration to the substitute model. Under the `server-side-fallback-2026-07-01` beta header, this happens when the fallback entry says nothing about thinking and its `model` supports the thinking `type` that the request set. To set the configuration directly, the caller uses the optional `thinking` field of the `fallbacks` entry, which takes `BetaThinkingConfigEnabled`, `BetaThinkingConfigDisabled`, `BetaThinkingConfigBetweenTools`, `BetaThinkingConfigAdaptive` or null.